Tool rules on an MCP server in the Enterprise Admin Console can't be applied by the Claude for Microsoft 365 add-in. Any rule therefore removes the entire server from the add-in, including a rule set to "allow". Where the rule sits decides who is affected. A rule in the server's "Tool policy" takes the server from all members, and a group's permission policy can't clear it. A rule in a group's permission policy takes it from everyone in that group, even when another of their groups selects the server with no rule.